**My CSV fits in the prompt fine. Is uploading it and setting up code execution really worth the extra work? I'd like numbers.**

Fitting isn't the same as working well. Anthropic asked Claude Sonnet 5 a set of 25 aggregate questions about a public CSV of 1,862 rows, with reference answers computed by pandas.

Pasted into the prompt, the table added about 91,000 input tokens to each request. The model answered 7 of 25 correctly, and the run cost $5.01.

Uploaded through the Files API and queried with code execution, the same model answered 25 of 25 for $0.40, roughly a twelfth of the cost.

Claude Opus 5 followed the same pattern. Prompt caching was used in neither approach, so read the costs as uncached figures.